The `update` skill of the productivity plugin in anthropics/knowledge-work-plugins suggests new memories when run in `--comprehensive` mode. Claude surfaces entities that are not yet in memory, listing new people and new projects or topics with how often each was mentioned and in what context. It also suggests cleanup, for example asking whether a project with no mentions in 30 days should be marked completed. Suggestions are grouped by confidence: Claude offers to add high-confidence items directly and asks about low-confidence ones.